Whether a prototype matches what engineers eventually build depends on what it is made from. Lookalike buttons and forms that Claude draws itself resemble the product but are not the same pieces. Giving Claude access to the components the product actually ships with closes that gap, because Claude Design then assembles the screens from those real components instead of approximations.